The LEARNINGS.md deployment checklist for Anthropic's archived riv2025-long-horizon-coding-agent-demo continues past the second `make deploy-infra` pass with permission work on the AgentCore execution role. The deployer adds one inline policy for ECR permissions, another for Bedrock inference profile permissions and a third for CloudWatch Logs permissions. SSM permissions are the fourth item, and they are added only if they are not already present.